**Horizontal bars with formatted value labels in PptxGenJS**

To show revenue by geography as horizontal bars with a formatted figure on each bar, a PptxGenJS slide can pass `pptx.charts.BAR` to `slide.addChart()` along with these options:

```javascript
barDir: 'bar', chartColors: ['FF6B35'], showValue: true,
dataLabelFormatCode: '$#,##0.0B',
title: 'Revenue by Geography'
```

Here `barDir: 'bar'` accompanies the bar type for the horizontal chart, `showValue: true` puts the numbers on the bars, and the format code `'$#,##0.0B'` controls how they read. This combination comes from the chart examples in fsi-strip-profile, the company profile skill in the investment-banking plugin of Anthropic's anthropics/financial-services GitHub repository.